**Switching browsers just once**

Normally, a sales analyst lets Claude browse beside her conversation in Claude Desktop. Today she has a long report open in Chrome and wants it summarized, but she'd rather not change a setting and then change it back.

She can ask for the other browser by name for a single task. Her default is Claude's built-in browser; the alternative is Claude in Chrome, an extension she has to install that lets Claude work in her own Chrome browser. She types:

> *Use Claude in Chrome to summarize the report I have open.*

If the browser she named isn't available, Claude tells her and asks before switching to the other one. Had she named no browser at all, Claude would continue with whichever browser is available. Someone whose default is Claude in Chrome can ask for the built-in browser by name in the same way.